**Q: Does a self-hosted Claude Managed Agents server force tool calls for all kinds of tools? I assumed it does, and that `forced_tool_choice_supported` covers all of them.**

Its reach is narrower than that. The server sends a request that forces a model to call one tool only to run a `web_search` or `web_fetch` call.

`forced_tool_choice_supported` is a field of a model's entry in `models.settings`, the file-only setting that changes or adds models in the server's catalog, keyed by model ID. The field says whether the model accepts such a forcing request. With `false`, the server never forces a tool on that model. If the model is in the built-in catalog and you omit the field, it keeps its built-in value.